`SDKCompactBoundaryMessage` in the TypeScript Agent SDK marks a conversation compaction boundary. It is a system message, identified by `type: "system"` together with `subtype: "compact_boundary"`. Besides `uuid` and `session_id`, it has a `compact_metadata` object with two members: `trigger`, which is either `"manual"` or `"auto"`, and `pre_tokens`, which is a number.

```typescript
type SDKCompactBoundaryMessage = {
  type: "system";
  subtype: "compact_boundary";
  uuid: UUID;
  session_id: string;
  compact_metadata: {
    trigger: "manual" | "auto";
    pre_tokens: number;
  };
};
```